A school office assistant runs most handouts through an old photocopier and has seen colored title bars come out as solid dark slabs. She wonders whether worksheets a teacher makes with Claude for Teachers will survive that machine.

The k12-lesson-plan-creation skill in Anthropic's repository anthropics/k12-teacher-skills covers this in its rendering guide, claude-artifact.md. The guide assumes its Design pages, the US-Letter pages a teacher edits in Claude and exports as a PDF, will be printed in black and white and often photocopied. Color may appear, but nothing may depend on it. Every page's background must be plain white (#ffffff), and each page keeps a print margin. Titles and table headers are set in dark text and never as white text on a filled bar, because a filled bar photocopies as a black block.